To check whether an admin has removed one of the organization's marketplaces, query the Claude Compliance API with `GET /v1/compliance/activities` and look for the deletion record. Its `marketplace_id` string tells you which organization marketplace was deleted, and its `actor` field is included as well. The record's `type` value is `marketplace_deleted`, and the response schema calls the object `MarketplaceDeleted`.